**ZDR eligibility for Managed Agents sandboxes you host**

Zero data retention (ZDR) does not cover Claude Managed Agents with self-hosted sandboxes, the beta feature that runs tool calls on your own infrastructure. One exception exists: self-hosted Managed Agents under Legacy ZDR. Outside that case, moving tool execution to your hosts does not make the feature eligible. Managed Agents sessions are stateful resources, and a session's transcript persists until you delete it.